Halfway through reassigning roles for a batch of new contractors, Oskar sees one call come back with HTTP status 400. His script treats every 400 as a typo in the request, so he starts rereading his JSON.

Before doing that, he should look at the response body. The Claude API's Update Workspace Member endpoint, `POST /v1/organizations/workspaces/{workspace_id}/members/{user_id}`, which changes a user's workspace role, can return the error code `workspace_member_limit_exceeded` with HTTP status 400. That code appears as the value of `error.details.error_code`.

Oskar adds a check: when the status is 400, the script reads `error.details.error_code` and reports `workspace_member_limit_exceeded` as its own case. Failures without that code go down his ordinary error path, since the endpoint can also return the general HTTP errors that any Claude API method can return.